A large review might be divided among several agents, each taking a share of the work. The Claude Managed Agents beta supports this kind of coordination, with session threads and tool confirmations that are cross-posted. Two pieces of agent configuration are involved. One is a system-prompt line for runs. The other is the agent's `multiagent` setting, given this value (subagent contents omitted):

```
{type: "multiagent_20261001", subagents: {...}, workflows: {type: "enabled"}}
```